**How `pdf_to_base64_pngs` renders pages**

`pdf_to_base64_pngs` is the Python function in the Claude Cookbook recipe "Using Haiku as a sub-agent" that turns a PDF into images for Claude Haiku 5.5. Using PyMuPDF (imported as `fitz`), it opens the file, loops over the page numbers and loads each page. Every page is rendered to a pixmap with a matrix of `300 / 72` in both arguments, and the pixmap's width, height and samples become an RGB PIL image.

```python
doc = fitz.open(pdf_path)
for page_num in range(doc.page_count):
    page = doc.load_page(page_num)
    pix = page.get_pixmap(matrix=fitz.Matrix(300 / 72, 300 / 72))
    image = Image.frombytes("RGB", [pix.width, pix.height], pix.samples)
```